A restaurant group runs a usage digest across its linked organizations. The catering arm's transcripts have failed all afternoon, so the on-call developer is about to switch off the entire digest. Catering supplies its own encryption key, and the failures all read `Captured content is temporarily unavailable. Try again shortly.`

A full shutdown is more than the situation needs. When this 503 keeps recurring on the Compliance API local session messages endpoint (transcripts of sessions run on users' machines) for an organization with a customer-managed encryption key, the error should be treated as persistent:

1. Stop walking that organization's transcripts.
2. Check the key's status in the key management service.
3. Keep everything else running, because transcripts in other linked organizations, and session metadata everywhere, are unaffected.

On a later run, each session's walk restarts without `page`, since messages cursors expire 24 hours after the walk's first page.